**Q: For a big QA transcription run on Zoom Scribe batch mode, I'm planning webhooks feeding a queue instead of polling. Is that the recommended pattern?**

Yes. For large volumes of compliance or QA transcription, the `scribe` skill in the partner-built Zoom plugin for Claude prefers webhook plus queue ingestion over synchronous polling. The preference is tied to volume. In the skill's general batch flow, where you submit a job with `POST /aiservices/scribe/jobs`, you can track the job's state either by webhook or by polling. It is for large volumes in the compliance/QA scenario, where transcripts are generated offline for audits, QA scoring or archival search, that the skill picks webhooks with a queue.